Guests ask a hotel chain's concierge bot for all sorts of things, so Claude (`claude-haiku-5-5`) first calls a custom `lookup_tools` tool that picks the relevant tools from each property's catalog. Some properties answer slowly. The bot already replies "still working" to slow booking jobs, and the developer wants to treat the lookup the same way.

That "still working" reply is a running result from async tools on the Messages API: a `tool_result` with `status: "running"`. The lookup can't use it. This is custom tool search, and its result has `tool_reference` blocks. A call whose result has such blocks can't be async.

The application instead waits until `lookup_tools` has finished and sends one final result, meaning a `tool_result` without the running status. That result contains only the `tool_reference` blocks, with no "search complete" text beside them. The booking tools can still run as async calls.